**AWS accepted the EFS bucket, but deliveries fail**

Failed deliveries to a bucket that AWS accepted can come from the bucket's own configuration. For Enterprise Frontier Safeguards (EFS), which keeps retained Claude prompts and responses in customer-controlled storage, two S3 settings have this effect on Amazon Bedrock. Check whether the bucket policy denies uploads that arrive without an encryption header, and check whether the bucket has an Object Lock default retention. Neither should be set on an EFS bucket.